Priya runs IT for a design agency on Claude Enterprise. A colleague built a Plugin in claude.ai, and Priya wants to know who that colleague has handed it to, starting with the latest additions. So far she has been asking around in chat.

The Plugins API of the Claude API answers this with the List Plugin Shares endpoint, `GET /v1/organizations/plugins/{plugin_id}/shares`. For a member-owned Plugin, it lists the shares the owner has given. A share can go to every member of the organization, to an RBAC Group, or to one member. Results come back most recently granted first, so the newest grants sit at the top of the first page.

Priya puts the Plugin's ID in the path and authenticates with an Admin API key that has the `read:plugins` scope. The Plugins API is available to Claude Enterprise organizations only, excluding those with HIPAA readiness enabled.